The "Search and Act" guide in the zoom-mcp skill of the partner-built Zoom plugin (Anthropic's knowledge-work-plugins repository) ends with four example prompts. Three cover finding meetings and acting on them: "Find meetings about the product launch in February and summarize them.", "Look up last week's all-hands and pull the recording resources." and "Search for Q1 planning discussions and create a Zoom Doc from the recap." The fourth, "I need to reschedule a meeting", is marked for handoff to the plugin's REST API skill.